The nightly job that writes product descriptions for a craft-beer marketplace runs under a service account, and it now has to work in a second Claude Platform workspace. The developer searches the workspace's own settings for a place to add it.

The place is the Service accounts page in the Claude Console, at `platform.claude.com/keys/service-accounts`. There, he selects **Add to workspace**, either in the account's menu or on the account's own page. Filtering the list by workspace afterward shows which accounts that workspace contains, so he can confirm the change.

Permissions decide whether he can do this himself. Adding a service account requires being an organization admin, or an organization developer who is also a Workspace Admin in the target workspace. Holding Workspace Admin without the organization developer or admin role is not enough.